**One keystroke too many while editing**

Jamal edits prompts quickly. He deletes a whole line, taps the left arrow out of habit, and on his old Claude Code install was thrown out of the conversation into agent view, the research-preview list of background sessions that `←` opens from an empty prompt.

Claude Code v2.1.218 added a guard for this. A `←` pressed within two seconds of a deletion that emptied the prompt, or of moving through prompt history, showed `Press ← again to open agents`. In an attached session (a background session opened as a full conversation) the message was `Press ← again to go back to agents`. The switch happened only on a second press at least a second later, where earlier releases switched immediately. That release also stopped a `←` arriving inside pasted or scripted input from triggering the switch. Jamal gets both protections on v2.1.218 or later.